An operations analyst tracks token consumption for her company's Claude API work. For the background jobs that reorganize an agent's memory store, she has been guessing from the size of the store.

Each of those jobs reports its own counts. The job is a dream, an asynchronous job in the Claude Dreams API that reads a memory store and past sessions. Calling `GET /v1/dreams/{dream_id}` returns a `BetaDream` object whose `usage` object has four token fields:

```json
"usage": {
  "cache_creation_input_tokens": 0,
  "cache_read_input_tokens": 0,
  "input_tokens": 0,
  "output_tokens": 0
}
```

She can record `input_tokens`, `output_tokens`, `cache_creation_input_tokens` and `cache_read_input_tokens` for each `drm_...` ID in place of her estimates. Archived dreams are returned as well, so she can include them. The Dreams API is in research preview, and this shape may change without the deprecation period used for stable endpoints.